A kitchen cabinet layout service lets each customer pick a Claude model. Thinking is on, nobody configured how much past reasoning to retain, and on some models the expert consultations are repriced in full each turn.

The consultations use the advisor tool (Claude Messages API, beta header `advisor-tool-2026-03-01`) with `caching` set to cache the advisor model's transcript. When thinking is on and `clear_thinking` has no explicit configuration, the default differs by model:

- **All turns kept:** Claude Opus 4.5 and later Opus models, Claude Sonnet 4.6 and later Sonnet models, Claude Haiku 5.5, and Claude Fable and Claude Mythos models.
- **`keep: {type: "thinking_turns", value: 1}`:** Opus models before Claude Opus 4.5, Sonnet models before Claude Sonnet 4.6, and Haiku models through Claude Haiku 4.5.

The second default shifts the advisor's quoted transcript, causing cache misses that raise cost without affecting advice quality. An explicit `keep: "all"` avoids them.